Finding the Datadog monitors that match `status:alert team:foo` is a faceted search: the `query` goes to `GET /api/v1/monitor/search`, and the response holds `monitors[]` and `metadata`. Results per alert group come from `GET /api/v1/monitor/groups/search` instead. A known ID leads to `GET /api/v1/monitor/{id}`. The full list, with `name`, `tags`, `monitor_tags`, `with_downtimes`, `group_states` (`all`, `alert`, `warn`, `no data`), `page` and `page_size` as parameters, comes from `GET /api/v1/monitor`. These read endpoints appear in the datadog-api skill of Anthropic's claude-tag-plugins repository.